After someone accidentally erased a folder of blueprints, an architecture-rendering studio decided that every Google Cloud Storage bucket should gain deletion recovery and locked retention. The rollout list includes the bucket that receives Claude's safety data.

That bucket must come off the list. It was created by Anthropic's Terraform file for customer-owned storage, an Enterprise Frontier Safeguards (beta) feature that keeps Sealed Safety Data in your cloud account. Altering what the file created can lose data or end Anthropic's access, even when the change looks protective.

On this bucket, don't turn on soft delete, a retention policy, object retention, a default hold or Requester Pays. Versioning has to remain on. Adding a lifecycle rule that deletes objects is also ruled out; the file already set up the bucket's own lifecycle rules.